# Worked example: from the `demo` command to a button reply

This example traces one exchange through the sample Team Chat chatbot in the Zoom plugin (`partner-built/zoom-plugin` in the GitHub repository anthropics/knowledge-work-plugins).

A user sends the bot the command `demo`. Zoom delivers a `bot_notification` event, the type triggered by a slash command or a direct message. Its payload holds four fields that the handler reads: `toJid`, `cmd`, `accountId` and `userName`. The text that the user sent is in `cmd`.

The bot's command router lowercases that text and tests it with `cmd.toLowerCase().includes(...)`, so `DEMO` and `Demo` match as well. It checks `help` first, then `ping`, then `demo`. This message reaches the third branch:

```javascript
await sendMessageWithButtons(toJid, accountId, {
  title: 'Demo Buttons',
  message: 'Click a button below:',
  buttons: [
    { text: 'Option A', value: 'option_a', style: 'Primary' },
    { text: 'Option B', value: 'option_b', style: 'Default' },
    { text: 'Cancel', value: 'cancel', style: 'Danger' }
  ]
});
```

Each button is an object with `text`, `value` and `style`, and the three shown use the styles `Primary`, `Default` and `Danger`. Had the user typed `help`, the bot would have listed its commands. Typing `ping` would have returned "Pong! 🏓", and unmatched text would have been echoed with a suggestion to type "help".

Next the user clicks Option B. Zoom sends an `interactive_message_actions` event whose payload carries `actionItem`, `toJid`, `accountId` and `userName`. The button's `value` comes back as `actionItem.value`, here `option_b`, and the click handler switches on it and replies '✅ You selected Option B'. A value with no matching case gets an "Unknown action" message that includes the value.